**Translating a product manual into twelve languages with Claude Managed Agents: an annotated plan**

**Step 1. State what finished means.** The session gets an outcome, which is a target result with a rubric attached. Here the target is twelve complete translations, and the rubric asks that every chapter be present and that product names stay untranslated. The translating agent does not mark its own work. A separate grader applies the rubric and continues checking until the target is met.

**Step 2. Divide the job.** Multiagent orchestration lets the session's agent pass work to other agents, either as subagents or in workflows. Twelve similar tasks suit a dynamic workflow, a program that the agent itself writes to run many agents in the background and merge what they return. For a hard decision, such as how to treat regional variants, the agent can consult an advisor model.

**Step 3. Supervise each translator.** Every agent in a multiagent session works in a session thread. The localization lead can list the threads, stream the one producing German, interrupt it if the terminology drifts, and archive threads that are no longer needed.

**Step 4. Stay in contact during slow calls.** A lookup in the company's terminology system can take a while. With async tools, the agent carries on working and answers the lead's messages while its tool calls are still running.

**Step 5. Show replies as they form.** The lead's dashboard uses event deltas. These are live previews of the agent's response text, delivered on the session event stream while the model is still generating.